**What is this `encrypted_content` blob?**

*Tried `claude-haiku-5-5` as my advisor and the result holds something called `encrypted_content`. Did I switch on a setting by accident?*

You didn't; the advisor model determines the shape. With the Claude API advisor tool (beta), the `advisor_tool_result` block's `content` has type `advisor_redacted_result` whenever the advisor returns encrypted output. That variant has the fields `encrypted_content` and `stop_reason`.

The encrypting advisors are Claude Opus 5.6, Opus 5.5 and Opus 5; Claude Fable 5.2, Fable 5.1 and Fable 5; Claude Mythos 5.2, Mythos 5.1 and Mythos 5; Claude Sonnet 5.6 and Sonnet 5.5; and Claude Haiku 5.5. You can't read the payload, only replay it by appending the full `response.content` to `messages` on the next turn. Claude Opus 4.8, by contrast, returns plaintext `advisor_result`.